`NotFoundError` from Anthropic's Python SDK, when calling Claude in Amazon Bedrock, means AWS answered with status 404 and couldn't find something the request named. Check the model ID in your code. In Claude in Amazon Bedrock, model IDs start with `anthropic.`, so the argument for Claude Sonnet 5 has to read exactly:

```python
model="anthropic.claude-sonnet-5"
```